An architecture competition wants separate opinions on each entry, so its judging tool has several agents write scores to disk during a workflow run on Claude Managed Agents (beta). A run is one execution of a dynamic workflow that the session's agent wrote, with the work spread across threads. The developer assumed each judge was sealed off, but later scorecards echo phrases from earlier ones.

Each thread does have its own conversation history. The files are another matter: a run's threads share the session's container and files, so one judge can open another's scorecard unless its prompt keeps it away.

The place to check is the workflow's prompts for the judging agents, which should tell each one not to read the others' files. For an agent that the workflow defined, the `system` on the thread's `agent` shows its prompt without a paid turn.